Questions about tracing Claude Platform usage tend to fall into five groups: what each tracing form covers, how to set up tracing in an SDK, how to add a destination, which fields a destination request takes, and what a span contains. Each group has its own OpenTelemetry page. In the same order, they are the overview, SDK tracing, API tracing, the telemetry destinations API reference and the span reference.